Carla's finance department tags its finished models with a sensitivity label. She wants Claude for Excel to confirm every edit in those workbooks while working freely in scratch files. Her admin's first attempt restricted the analysts in every file they opened.

That attempt used `disabled_features`, the Claude for M365 configuration key that turns features off org-wide or per user. For document-scoped control, such as disabling a feature only on files carrying certain sensitivity labels, the key to use is `access_policies`. A statement in it that has no resource behaves exactly like `disabled_features`.

The setup wizard for third-party platform deployments documents both keys in full through two commands:

```text
/claude-for-msft-365-install:manifest
/claude-for-msft-365-install:access-policies
```

When writing the statements, the admin identifies labels with `mip_label_guid`, not `mip_label_name`, because some files store only the label's ID.